**Attaching workspaces to a federation rule in the Claude API**

Which workspaces a federation rule has can be checked in the Claude API with a `GET` request, and another workspace can be added to the rule with a `POST` to the identical path:

```
/v1/organizations/federation_rules/{federation_rule_id}/workspaces
```

An Admin API key is not accepted for either beta call; the caller must present an OAuth access token that has the `org:admin` scope. The read is named List Federation Rule Workspaces, and the addition is named Add Federation Rule Workspace.